**Running a Python callback before Bash commands**

Suppose a Python agent built with the Claude Agent SDK should call your function when the Bash tool is requested. Write an async callback, wrap it with the pattern `"Bash"` in a `HookMatcher`, and list it under `"PreToolUse"` in `ClaudeAgentOptions`. Then open a `ClaudeSDKClient` with those options. The empty object returned below makes no decision, so normal permissions apply.

```python
import asyncio
from claude_agent_sdk import ClaudeSDKClient, ClaudeAgentOptions, HookMatcher


async def my_callback(input_data, tool_use_id, context):
    return {}


async def main():
    options = ClaudeAgentOptions(
        hooks={"PreToolUse": [HookMatcher(matcher="Bash", hooks=[my_callback])]}
    )

    async with ClaudeSDKClient(options=options) as client:
        await client.query("Your prompt")
        async for message in client.receive_response():
            print(message)


asyncio.run(main())
```